A program manager has a half-hour meeting to settle a choice between coating processes scored on six factors. She wants to know which factor is worth debating, since arguing over all six would use up the time.

The trade-study-report skill in the Claude for Manufacturing plugin tells Claude to name the criterion that the decision is actually sensitive to. This is one of four questions in its sensitivity analysis, the step that varies a trade study's criterion weights and watches the ranking. The reasoning is that some criteria can move over a wide range without changing the outcome, while one often decides everything. Which one it is changes the discussion: a decision that rests entirely on the cost weighting "is a different conversation from one that rests on manufacturability, even if both currently point to the same option."